Before executing a custom tool for a Claude Managed Agents (beta) agent, a client must establish that the call is permitted. Some calls are already allowed, some need your decision sent ahead of execution, and the rest must be skipped. The confirmation references the event through `tool_use_id`, while the result uses `custom_tool_use_id`. The field on `agent.custom_tool_use` that separates the cases is `evaluated_permission`. The Python below assumes you supply `approved_by_user` and `call_tool`.

```python
def answer(event):
    ok = event.evaluated_permission == "allow"
    if event.evaluated_permission == "ask":
        ok = approved_by_user(event.name, event.input)
        client.beta.sessions.events.send(session_id, events=[{
            "type": "user.tool_confirmation",
            "tool_use_id": event.id,
            "result": "allow" if ok else "deny",
        }])
    if ok:
        output = call_tool(event.name, event.input)
        client.beta.sessions.events.send(session_id, events=[{
            "type": "user.custom_tool_result",
            "custom_tool_use_id": event.id,
            "content": [{"type": "text", "text": output}],
        }])
```